**Checking model, speed, and effort in a Claude Code trace**

To learn which effort level Claude Code applied to an API call (`low`, `medium`, `high`, `xhigh`, or `max`), read `effort`, available from v2.1.274 and omitted whenever no level was sent, such as for a model without effort support. Whether the call ran `fast` or `normal` is in `speed`. The kind of parent span, `interaction`, `tool`, or `standalone`, is in `llm_request.context`, and the model identifier is in both `model` and `gen_ai.request.model`. All of these belong to one beta tracing span, `claude_code.llm_request`.